Auto memory is the Claude Code feature through which Claude saves learnings automatically as the user works, for example the user's preferences. At session start, Claude Code loads the first 200 lines or 25KB of MEMORY.md, whichever limit comes first. This loading takes place only while auto memory is on.